Requests for an overview of a topic take a different path from single-fact questions in the Claude Cookbook's multi-document agents example (LlamaIndex, Python, March 2, 2024, using `claude-opus-5-5`). The sports question below reached the Boston `ReActAgent`, and the question about positive aspects reached the Chicago one. Each city agent can choose between a fact-retrieval tool, `vector_tool`, and a summarization tool, and in both of these runs the agent logged `Action: summary_tool`.

```python
response = query_engine.query("Summarize about the sports teams in Boston")
response = query_engine.query("Give me a summary on all the positive aspects of Chicago")
```